# A pairing conversation: attaching a tunnel to an agent

Two engineers have the Docker Compose quickstart for MCP tunnels on Claude Platform (research preview) running on a laptop. The sample MCP server sits behind a route named `echo`, and they want Claude to call it.

**Priya:** The containers are up. Where does Claude come in?

**Marco:** In the Claude Console. Open `platform.claude.com/sessions` and click **Create session**. The **Agent** dropdown has **Create new agent**. Name the agent and leave the prefilled model alone.

**Priya:** How does the agent learn about our server?

**Marco:** Look under **MCP servers**, click **MCP server** and pick our tunnel. Then type `echo` for **Subdomain** and `mcp` for **Path**.

**Priya:** The card says **Needs vault**. Did we skip something?

**Marco:** No. This sample server has no authentication, so we can disregard **Needs vault**, and **Connect** too if it shows up. Choose an environment next. A warning can appear there saying that the environment blocks MCP servers, so watch for it. Then click **Create session**.

**Priya:** What should I type?

**Marco:** "Use the hello tool to greet tunnel." A tool call and then its result mean the whole path works.

**Priya:** Both appeared. Do we ship this setup?

**Marco:** This one is the shortest path for local testing, and production has two other routes. Deploy with Docker Compose gives a hardened deployment on a single host, with or without programmatic access. Deploy with Helm targets Kubernetes and manages credentials automatically.